**Q: I only care about P1 incidents. Can an MCP event subscription be narrowed like that, and are the arguments good for anything besides filtering?**

Yes to both, provided that the event type defines such arguments. In SEP-3415 (the MCP Events extension, created 2026-10-05, for protocol revision `2026-07-28` and later), an event type's `inputSchema` is a JSON Schema for valid subscription arguments. It mirrors the `inputSchema`/`arguments` pairing on MCP tools.

Arguments may be filters that narrow the event stream, transforms that modify payloads, or other server-defined configuration. An `incident.created` type might offer this filter property:

```json
"severity": { "type": "string", "enum": ["P1", "P2", "P3", "P4"] }
```

An `email.received` type might offer `from`, a glob pattern that filters by sender address, and `redact_pii`, a boolean transform that strips PII from event payloads. Read the schema from `events/list` to see what a given server accepts.